**Who makes the safety plan tool Claude links to? Do I need to sign up?**

Koko provides it, and you don't need an account. Koko is a nonprofit that builds free, anonymous mental health tools, and it is not part of Anthropic. Its tool helps you write a safety plan, a short, personal guide for getting through moments when thoughts of suicide or self-harm come up. Making one takes about five minutes. You're guided one step at a time, and you decide what goes in it. The tool is free and anonymous, although data usage charges from your carrier may apply. Koko doesn't see your Claude conversations or your account.